**Test connection** shows an administrator the verdict that an AI security server sent back. It applies to Inference hooks, where Anthropic calls your HTTPS server for allow or deny decisions on behalf of a Claude Enterprise organization (no other organizations have the feature). The administrator first sets the server's URL as the endpoint and then runs the test. With a starter server that allows every request, the result reports the allow verdict, which confirms the first round trip.